**Did an update clear the session's metadata?**

A client of beta Managed Agents on Amazon Bedrock cannot always answer this from the event stream alone. An update that left metadata alone and one that wiped it can look the same, with the field either missing or equal to `{}`. Only reading the session settles which happened. If entries are present, though, they are the full post-update set and can be trusted as such. The field in question is `metadata` on the `session.updated` event.